Devon maintains a contract-drafting skill that only six colleagues use, and his manager wants to retire it. He believes those six run it constantly and needs a count of uses, not of people.

The `invocation_count` field of the Claude API's beta Get Skill Usage endpoint gives that number. It is the total number of times a skill was invoked, whereas `distinct_user_count` gives the number of users. The endpoint is open to Claude Enterprise organizations through an API key with the `read:analytics` scope.

Daily values of `invocation_count` can be summed, and date-range rollup mode (`starting_date`/`ending_date`, with the end date exclusive) returns that sum directly:

```
GET /v1/organizations/analytics/skills?starting_date=2026-04-01&ending_date=2026-07-01&filter[]=skill_name:contract-drafting
```

If the field comes back null, invocation reporting is not enabled for the organization.